**I assumed the PHP SDK had no way to touch our IP allowlist or connectors through the Admin API. Still true?**

That was overtaken by version 1.19.0 of the Anthropic PHP SDK (anthropic-sdk-php), published on 2026-12-09. It added support for reading the IP allowlist and for replacing it. The Admin API coverage also grew to include Connectors, Connector Requests and Connector Request Blocks. Alongside those, the release added endpoints for Claude Tag Bundle repositories and plugins. If your installed version is older than 1.19.0, that explains why you couldn't find these methods, and upgrading to 1.19.0 or later brings them in.